To see why the Compliance API rejected a key, compare the scopes the key has with the scopes the endpoint would accept. The 403 response supplies both. Here is what comes back when a Console Admin API key tries to list chats:

```json
{
  "error": {
    "type": "permission_error",
    "message": "Missing required scopes. Got: ['api:admin', 'read:compliance_activities'] Needed one of: ['read:compliance_user_data', 'read:org_audit']"
  }
}
```

Neither `read:compliance_user_data` nor `read:org_audit` appears among the key's two scopes, which is why the call fails with `"type": "permission_error"`.